`usage` is one of the fields that an eval runner has to record for each case in the `/claude-api hillclimb` flow, which improves a Claude-powered app over repeated eval runs. It holds three kinds of token count: input, output and cache. The field is saved case by case, next to the transcript, `model` and the grade dict. A runner whose only output is an aggregate score captures too little for hill-climbing.